A backend developer at an online marketplace has just cloned Anthropic's claude-cookbooks repository from GitHub. She wants to try the example that turns a written content policy into rules a program can enforce, but first she needs the Python packages in place.

The content policy enforcement cookbook lives in `capabilities/content_moderation`, and its README gives two ways to install what it needs. Working inside the cloned repository, she goes to the repo root and runs:

```bash
uv sync --all-extras
```

The location matters: that command is meant for the repo root. If she wants a standalone setup instead, the README's alternative installs two packages with pip:

```bash
pip install anthropic python-dotenv
```

With either route done, she can move on to the notebook, `guide.ipynb`, or the evaluation script.